Consider an organization that runs several applications on the Claude Messages API and saves each response's `id` next to the application name and conversation that produced it. Later, a record of a human view by Anthropic personnel arrives in its Compliance API Activity Feed. Looking up the record's message ID in the saved logs reveals the matching application and conversation. The lookup value is `resource_details.id`, found in the `anthropic_access` event that Access Transparency emits.